Jonas has just become tech lead on a warehouse scanner project and is staring at an empty file. He knows Claude's pull request reviews need written instructions, and he wants a starting shape to adapt.

Those instructions go in `REVIEW.md` at the repo root. Anthropic's AI-native SDLC playbook gives this four-section example:

```markdown
# Review instructions
## Passes
Run three passes and tag each finding with its pass:
- Bugs: logic errors, broken edge cases, subtle regressions
- Security: injection risks, authentication gaps, PII in logs
- Compliance: the change matches spec.md, plan.md and our design principles
## What Important means here
Reserve Important for findings that would break behavior, leak data
or breach a policy. Style and naming are nits.
## Cap the nits
Report at most five nits per review; summarize the rest as a count.
## Do not report
Generated files under src/gen/ and anything CI already enforces.
```

Here `spec.md` is the spec and `plan.md` is the implementation plan. Jonas can swap `src/gen/` for wherever his repo keeps generated files.